Four slides are left on a private equity associate's outline: one defining the market, one sizing it, one on rivals and one summarizing the numbers. He is unsure how to lay out each. The formatting standards of the Pitch Agent's pitch-deck skill, in Anthropic's anthropics/financial-services repository, give a typical structure for each type. Market definition slides use label boxes with bullet content plus commentary sections. TAM/sizing slides, which cover market size, combine metrics callouts, data tables and key takeaways. Competitive analysis is shown in comparison tables or matrices. Financial summaries pair charts with supporting data tables. These are described as typical structures, and the specific layout should still follow the template provided, so he fits each pattern into the slide designs his template offers.